A Compliance Access Key (prefix `sk-ant-api01-...`) comes from claude.ai, where either the primary owner or an organization owner creates it. It is the key type intended for full Compliance API access. That means the Activity Feed, which records who did what and when, plus chats, files, projects, sessions, users, organization metadata, and organization settings. A standalone Claude Console organization, one without a parent organization, cannot create this kind of key.